**CLAUDE.md and the system prompt**

CLAUDE.md, the project instructions file, does not modify the system prompt in the Claude Agent SDK. The SDK injects the file's content into the conversation as project context instead. This sets it apart from `systemPrompt` with `append`, which adds text to the end of the `claude_code` preset prompt, and from a custom `systemPrompt`, which replaces that prompt. The CLAUDE.md files that get injected are the ones your `settingSources` option loads.